# An engineering lead asks about GitHub features and Inference hooks

A lead at a Claude Enterprise organization put four questions to the colleague who runs the AI security server, the endpoint that Inference hooks call for an allow or deny verdict on governed requests.

**"Our pull requests get reviewed by Claude all day. Does your server see those reviews?"**

Not the ones from Code Review, the research preview feature that runs reviews on GitHub pull requests. Its model calls fall outside Inference hooks. If one of your developers runs `/code-review` locally in Claude Code, that review is governed.

**"We wrote custom classifiers for Claude Approvals. Are those checked?"**

No. Claude Approvals, in beta, makes model calls to evaluate pull requests, and those include runs of the custom classifiers a repository defines. The pull request content, the classifier prompts and the tool calls in those calls aren't sent to my endpoint.

**"What about Claude Security?"**

It depends on which part. The hosted scans of connected repositories, in beta, are not governed. Once a user opens a session to fix a finding, that session is governed, and so is the Claude Security plugin in Claude Code.

**"Why are these treated differently from a chat?"**

They are features Anthropic runs for the organization, and they make model calls of their own. Governed requests are the inference requests behind a user's conversation or session, and these calls aren't in that group. We get the results, but we don't see the transcripts and nothing comes to my server. The calls that build smart reports are in the same category.